**Q: Is there a caching difference between rewriting a past message and just adding another one? I use Claude with four `cache_control` markers.**

There is, and it amounts to one segment. Take a Messages API prompt with cache breakpoints, the blocks marked with `cache_control`, on tools, instructions, RAG documents and conversation, in that order.

- **Append a turn, leave earlier content untouched:** all four cached segments are reused.
- **Alter the conversation, keep tools, instructions and documents identical:** the first three segments are reused, and the conversation segment is invalidated.

The three earlier segments survive because a change invalidates only its own segment and whatever follows it.

Be careful with rewrites on models with preserved thinking. Editing earlier content can return a 400 error when the request sends thinking blocks back, so put the change in a new message there.